Retyping a long inbox cleanup prompt, with its lists of what to flag and what to skip, is unnecessary after the wording has proven itself. In Claude in Chrome, the saved version can be picked on later runs by typing "/". To create it, ask Claude to save the prompt as a skill. The classic side panel, for those who still have it, has a method of its own: clicking the shortcut icon beneath the prompt stores it as a shortcut.